**Q: Can I send Claude Code's advisor only part of the conversation, at a moment I choose?**

No on both counts. The advisor, a deprecated tool that lets Claude consult a second model, always receives the full conversation, including every tool call and result. Claude controls when the calls happen, although you can ask for a consultation in your prompt.

For more control or a different configuration, consider two alternatives. A subagent with `model` set runs that model for an entire delegated subtask, and you can invoke the subagent yourself. The `opusplan` option runs the stronger model during plan mode, within `opusplan` limits, and then switches to Sonnet for execution. It starts when you enter plan mode.